**How to set up a Jupyter notebook for LlamaIndex with Claude Opus 5.5**

These Python steps follow the Claude Cookbook recipe "Multi-document agents" (published March 2, 2024), which builds one LlamaIndex agent per document.

1. Install LlamaIndex together with its Anthropic LLM package and its Hugging Face embeddings package.

```python
%pip install llama-index
%pip install llama-index-llms-anthropic
%pip install llama-index-embeddings-huggingface
```

2. Allow nested event loops. Jupyter keeps an event loop running behind the scenes, so starting a second loop for async queries nests one inside the other, which is normally not allowed. This step is needed only in a Jupyter notebook.

```python
import nest_asyncio
nest_asyncio.apply()
```

3. Put your Claude API key in the `ANTHROPIC_API_KEY` environment variable.

```python
import os
os.environ["ANTHROPIC_API_KEY"] = "YOUR Claude API KEY"
```

4. Create the two models. The LLM is Claude Opus 5.5, whose model ID is `claude-opus-5-5`, and the `Anthropic` class comes from `llama_index.llms.anthropic`.

```python
from llama_index.embeddings.huggingface import HuggingFaceEmbedding
from llama_index.llms.anthropic import Anthropic

llm = Anthropic(model="claude-opus-5-5")
embed_model = HuggingFaceEmbedding(model_name="BAAI/bge-base-en-v1.5")
```

5. Register both models on LlamaIndex's `Settings` object and set the chunk size to 512.

```python
from llama_index.core import Settings

Settings.llm = llm
Settings.embed_model = embed_model
Settings.chunk_size = 512
```

The recipe completes this configuration before it downloads any documents or builds any index. The variable `llm` stays in use afterward, because it is also passed directly to each document's agent.